**Claude Tag: blocked-action explanations and parallel lookups**

Claude Tag, through which Claude works in Slack, has two improvements of this kind in the Claude Code 2.1.268 changelog. When an action is blocked, Claude now says whether a permission check, its own decision to confirm first, or missing access stopped it. Reply speed also improved: Claude runs several read-only lookups (searching Slack, reading a thread, finding people) at once instead of one after another.